Role description, valid intents, few-shot examples, output format and the customer's ticket all reach Claude together in Anthropic's ticket routing example. The Python code first builds one string, placing the ticket inside `<request>` tags, and then submits that string to the Claude API as the content of a lone `user` message. The string is named `classification_prompt`, and it is passed through the `messages` parameter of `client.messages.create(...)`:

```python
messages=[{"role": "user", "content": classification_prompt}]
```